The admin panel of a trivia-night question writer cuts error text off after a few words, so the developer sees only that the fact-checking agent was rejected with a `400`. She has been toggling options at random.

Printing the whole message solves this, because a self-hosted Claude Managed Agents server puts its reason for refusing an agent with web tools at the end. Two causes are possible:

- **Web tools are off.** The message closes with a phrase such as `web_search is turned off`. She can turn on web tools on the server, or set `"enabled": false` in the agent's entry for that tool.
- **The agent goes past the server's limits.** The message names a domain that isn't allowed or a maximum content size. She updates the agent so that it stays within the server's limits on what agents can read.